# Deployment review: adding file uploads to a Python MCP server for Claude

These comments review a plan to ship a tool that receives files from Claude through the experimental MCP extension `io.modelcontextprotocol/files`. The server is already a connector in the Connectors Directory.

**1. The plan mounts the MCP `app` inside an existing web app.** Please serve it as its own process. A mounted `app` makes the Python server respond with `500`, and its log says "Task group is not initialized".

**2. The public host name isn't listed anywhere.** Add it to `allowed_hosts`. A missing host name shows up as `421`, or as `403` with `Invalid Host`. If a browser-based client is refused with `403` and `Invalid Origin`, list its origin in `allowed_origins`. On a TypeScript server, the matching settings are `hostHeaderValidation` for your host name and `originValidation` for the client's host name.

**3. The tool is returned to every account.** Everyone who uses the connector can see a new tool by default once it's deployed. To test it first, list it in `tools/list` responses for test accounts alone, and set `cacheScope` to `"private"` in every `tools/list` response that the server sends.

**4. Testers connect before they're registered.** Reverse the order. Claude can hold an account's `tools/list` response for up to about six hours, and a tester who connects early may not see the tool for that long.

**5. The schedule has no slack for a `server/discover` error.** If the server answered `server/discover` in the last day with an error that stops file transfers, no file moves and Claude shows no error. Recovering means waiting a day and starting a new session.